**Why is `tool_info` missing from my Inference hooks `tool_use` blocks?**

You are probably reading a prompt frame, the request sent before inference starts. Inference hooks, available only to Claude Enterprise organizations, include `tool_info` solely on tool call frames, which go to your AI security server before a response's tool calls run, in organizations with **Validate tool calls** on. There it is an object saying who runs or provides the tool. Elsewhere the key is left out, and it is never sent as `null`, so test for its presence.

The other fields of a `tool_use` block are `id`, the identifier that the matching tool result references; `tool_name`, the name of the tool; and `input`, the arguments the model passed to it.